Having the web search tool in `tools` leaves Claude free to skip it. A supported model such as `claude-opus-5-6` answers directly when a Claude API request draws on stable knowledge. That covers established facts, math, science fundamentals and coding concepts. It also covers creative writing and brainstorming, analysis of content that the conversation already contains, and ordinary conversational turns and greetings. In these cases the response comes without a search.